**Q: First decision in a Claude Enterprise rollout?**

Structure & Identity. It answers two questions: how many organizations your company runs in Claude Enterprise, and which groups live inside those organizations. It leads the five rollout decisions (ahead of Access, Governance, Spend, and Visibility) because every other control scopes to the groups you define at this stage. Which connectors people get depends on the groups existing, and spend caps attach to groups as well. Take care with it, because both the number of organizations and the group structure are among the settings that are hard to undo later.